**Why Claude Code asks before reviewing an untrusted folder**

A repository's git configuration and project settings can name programs, and once a folder is trusted, git and Claude Code are able to run them. That risk is the reason to trust a folder only if you trust the code inside it. Claude Code puts this decision to you when you start a cloud review from an untrusted folder with the `claude ultrareview` subcommand: it shows `Trust <folder>? [y/N]`, and typing `y` grants the trust. Ultrareview, the multi-agent review this subcommand launches, is in research preview.